One finance team may keep its data in Snowflake while another uses BigQuery, so a plugin file needs a way to refer to "the warehouse" without naming either. The finance plugin in Anthropic's knowledge-work-plugins repository on GitHub handles this by writing a tool category in place of a product name. A reference to the warehouse appears as `~~data warehouse`, and it can resolve to Snowflake, BigQuery or any other warehouse with an MCP server, depending on what the user has connected. The general form of this notation is `~~category`.